**Q: I pay for Max, so Sonnet 4.6 with the million-token window in Claude Code is part of my subscription, right? Opus 4.6 with 1M is.**

No, the two models are treated differently. Sonnet 4.6 with the 1 million token context window requires usage credits on every subscription plan: Pro, Max, Ultra, Team, and Enterprise. A higher subscription tier doesn't remove that requirement, and the tokens are billed to usage credits.

You're correct about Opus 4.6, whose 1M variant is included on Max, Ultra, Team, and Enterprise plans and needs usage credits only on Pro. API and pay-as-you-go users have full access to both 1M variants. Claude Code checks these plan requirements only when it connects to the Anthropic API directly.